**Q: Is Pyvar Arch Storage a bundle of several tools for people who just want to run pyvar?**

No on both counts. The Pyvar Arch Storage plugin in the Claude marketplace lists a single item under "What's included": a skill named `pyvar-arch-storage`. Its stated audience is contributors to the pyvar codebase, which is hosted at github.com/fibtecltd/pyvar. What the skill supplies is architecture notes, and their subject is how pyvar stores results. A developer working on the pyvar code who needs to understand its storage design is the reader that the skill's description has in mind.